**A grayed-out "Enable" button in HIPAA Compliance**

The "Enable" button under Organization settings > Data and privacy > HIPAA Compliance can appear grayed out, since some Claude Enterprise organizations can't enable HIPAA from organization settings. The Primary Owner can hover over the button to see what to do next. If the message says to contact Anthropic Support, the Primary Owner reaches out to Support to request HIPAA. HIPAA isn't enabled until a checkmark shows in the HIPAA Compliance section.